**Q: We've had Claude in Slack for ages, but now `@Claude` stopped answering in some of our old channels. One channel gets silence and another gets a notice. What's going on?**

Those channels are probably still on the Legacy version. If your organization used the earlier Claude in Slack app, Claude Tag doesn't answer `@Claude` mentions in any channel where Legacy is still in effect. A mention there gets the first of these outcomes that applies:

1. In a Slack Connect channel: no reply.
2. In a channel shared across workspaces in your Enterprise Grid: a notice that Claude can't respond there.
3. In a channel that includes a guest: the guest notice, unless the channel's guest setting is **Full access**.
4. In any other channel: the retirement notice.

Setting the channel's **Claude Tag version** to **New** moves it off Legacy.